**If I tell Claude Fable 5.1 to work autonomously, when does it still stop? We need it to check with us before deploying.**

Anthropic's autonomy system prompt block for Claude Fable 5.1 draws the line with these instructions:

```text
For reversible actions that follow from the original request, proceed without asking. Stop only for destructive actions or genuine scope changes the user must decide.
```

So reversible, in-scope steps go ahead, while destructive actions and real changes of scope wait for the user. For a confirmation specific to your product, add a sentence listing it right after the block's opening, which says the user isn't watching in real time. Leave that opening unchanged. In your case the added sentence could read:

```text
Always stop and ask for confirmation before deploying.
```